# Claude Agent SDK support questions: symptoms that are easy to misread

**My Python `query()` loop ended quietly, with some messages unanswered and no exception. Where do I look?**

Look at streaming input. A loop that stops early and raises nothing is a streaming input symptom. Three explicit messages share that category: `Prompt stream failed; closing stdin`, `Operation aborted` and `Claude Code process aborted by user`.

**I got `ProcessTransport is not ready for writing`. Which feature is involved?**

File checkpointing is the feature to troubleshoot. Its other symptoms are `File rewinding is not enabled`, `No file checkpoint found`, user messages that lack UUIDs, and checkpointing options that aren't recognized.

**`claude --version` works in my terminal, yet my Python app raises `CLINotFoundError` when I start it from my IDE. How can both be true?**

The Python SDK launches the Claude Code CLI through a `claude` executable, and an app that depends on `PATH` resolution sees only the `PATH` of its own process. IDEs and service managers launch processes outside your shell, often with a different `PATH`. Run `claude --version` in the environment where the application actually runs.

**The TypeScript SDK says `Claude Code native binary not found at <path>`, but I can see the file. What else could be wrong?**

That message has two possible causes: the file at the resolved path is missing, or the process can't access it. Confirm that the path in the message is the one where the file sits, then confirm that the application's process has access. The same checks apply to `Claude Code executable not found at <path>. Is options.pathToClaudeCodeExecutable set?`.